BoardWise is a plugin listed on the Claude marketplace, where its tagline reads "Calm board-defense guidance for licensed pros." Technically it is an MCP server, and its listing describes it as both read-only and educational. The people it serves are licensed professionals who are facing a matter before a state licensing board. What it returns is general educational information, which the listing distinguishes from legal advice.